**Q: Claude Security on GHES repos: yes or no? We're on a Team plan.**

Claude Security does support repositories on GitHub Enterprise Server (GHES), but your plan matters. The feature is in public beta and is available for Enterprise plans, at claude.ai/security. This is narrower than Claude Code's GHES support as a whole, which covers both Team and Enterprise plans. A Team plan therefore qualifies you to connect your GHES instance to Claude Code, while the Claude Security public beta is offered for Enterprise plans. For an Enterprise organization, the GitHub App from the guided GHES setup already carries permissions and webhook events that cover Claude Security.